# How to Turn an Idea into intent.md with Claude

These steps follow Anthropic's AI-native SDLC playbook (Claude Academy). They are for the originator, the person with the idea, who does not have to be an engineer and can work in claude.ai or Cowork. The result is `intent.md`, the Markdown proto-spec that starts the software development process.

1. **Describe the problem in your own words.** No formal language is required. You might tell Claude what you cannot do today, who is affected, what better looks like, or what is out of scope.
2. **Brainstorm until the idea is concrete.** Claude asks the questions an analyst would ask: scope, users, constraints, and what success looks like.
3. **Ask Claude to write the result as `intent.md`.** Have it use your organization's template. That template can be encoded as a skill, which a technical team member sets up and a lead signs off. It can cover the problem, the proposed outcome, affected users and systems, constraints, and open questions.
4. **Read the draft and fix it.** Correct anything that Claude misunderstood.
5. **Commit the file to the intent home.** This is the shared, version-controlled location for intent. The author and timestamp join the record with the commit, and the product owner picks the idea up from there.

Step 5 does not require Git experience. Once the repository exists, a connector to the version-control system (GitHub, for example) lets Claude commit Markdown files on your behalf from claude.ai or Cowork, so you do not need to use Git directly.